Thursday's pub quiz needs fresh questions, and the host's PHP script already gets a reply from Claude. His workaround is to dump the entire response object and copy the questions out by hand. With the Anthropic PHP SDK, the answer sits in `$message->content`, a list of content blocks, and the ones that are `TextBlock` instances carry a `text` property. A loop with `instanceof` prints only those:

```php
<?php
require 'vendor/autoload.php';

use Anthropic\Client;
use Anthropic\Messages\Model;
use Anthropic\Messages\TextBlock;

$client = new Client();

$message = $client->messages->create(
    model: Model::CLAUDE_OPUS_5_6,
    maxTokens: 1000,
    messages: [['role' => 'user', 'content' => 'Write five quiz questions about rivers.']],
);

foreach ($message->content as $block) {
    if ($block instanceof TextBlock) {
        echo $block->text . PHP_EOL;
    }
}
```

The top of the file matters too: the Composer autoloader comes first, followed by `use` lines for `Client`, `Model` and `TextBlock`.